# Design note: what can affect files and servers in a Compose deployment after a rollback

Two things outside the session itself shape how a rolled-back self-hosted Claude Managed Agents stack behaves on Docker Compose: your terminal's environment and the release's handling of session volumes.

## The terminal

Compose forwards certain shell values to your server, which then makes model calls with them. To prevent this, run the `unset` command below before any Compose command. A stack with extra Compose files needs all of them listed in `COMPOSE_FILE`, with `docker-compose.yml` and any `docker-compose.override.yml` among them.

```bash
unset ANTHROPIC_BASE_URL ANTHROPIC_API_KEY ANTHROPIC_AUTH_TOKEN
export COMPOSE_FILE=docker-compose.yml:docker-compose.egress.yml
```

For a custom project name, export `COMPOSE_PROJECT_NAME` too. Timing also matters when you reapply the idle cleanup limit, which governs deletion of idle sessions' files. The command that applies it, `docker compose up --build -d`, stops any sandbox that is running, so hold off until no session is active.

## The volumes

Session volumes store `/workspace` files on disk. On 0.16.x and earlier they go unmounted, so sessions can't see their earlier files and lose new ones when the sandbox stops. The volumes themselves survive and can be copied.

Upgrading again treats sessions in two ways. Volumes of sessions that were archived, deleted, or lost in a database restore are deleted by the upgrade, even when idle cleanup is off, so copy them beforehand. All other sessions get `/workspace` back in its pre-rollback state.